**Q: We've stayed on Claude Fable 5.1 because I figured older versions are cheaper. Is that right?**

No, for Fable on Claude Platform it runs the other way. Claude Fable 5.1 has a base price of $10 per million input tokens and $50 per million output tokens, and Claude Fable 5 charges the same. The newer Claude Fable 5.2 costs $8 per million input tokens and $40 per million output tokens, so it undercuts both.

Staying back doesn't gain you any room either. Fable 5, Fable 5.1 and Fable 5.2 all have a 1M-token context window and a max output of 128K tokens. Anthropic recommends the latest models where possible, and Fable 5.2 is the latest Fable model.